The owner of an outdoor gear shop is planning a spring sale and has to set up the advertising from nothing. He needs the overall campaign and the pieces that sit inside it, and he asks whether a tool in Claude can put that structure together.

Display & Video 360 by Markifact, a plugin in the Claude marketplace on claude.com, covers this kind of setup for Display & Video 360 (DV360). According to its marketplace listing, Markifact's Display & Video 360 MCP, the tool behind the plugin, builds three kinds of DV360 objects:

- campaigns
- insertion orders
- line items

For the spring sale, that means the campaign, its insertion orders and its line items all fall within what Markifact says the MCP can build. The listing also states that every change waits for approval, so the shop owner would approve what gets created.